The `created_by` test in the Claude Platform Plugins API identifies a key, and that is not always enough to identify an upload. It falls short in two cases: several runs share the key, or you do not know the key's `api_key_id`. In both, add a second comparison between the version's `release_notes` and the value that you sent with your upload before you decide that a plugin or version is yours.